**Is the Pine Labs One connector for Claude purely for looking things up, or can it actually do anything?**

It can take some actions as well. Through the Pine Labs One connector, which links Claude to a merchant's Pine Labs account, merchants can raise support tickets. They can also manage three kinds of things: PineAI agents, chat sessions and scheduled business reports. A merchant with a terminal problem, for instance, could raise a ticket through Claude and later check its status there. None of these actions moves money, since the connector does not initiate payments, refunds, payouts or transfers of funds.